"The Claude Code guide for startups" (August 20, 2026) examined how its "everyone ships" principle worked in practice and found that a division of labor remained: marketers still focused on marketing and developers on developing. What was open to everyone was the first step of taking an idea to a working prototype, which the guide calls going from 0 to 1. It also found that the most effective startups built mechanisms to make such contributions systemic, and it describes three: creating connections, standup showcases and sharing skills.